Developers using Claude Mythos Preview, or any Claude 4.6 or later model, have access to automatic summarization of earlier conversation turns on the Claude API. The work happens on the server and keeps a long conversation going once it would otherwise hit the context window limit. This capability is named server-side compaction, and its availability on these models is in beta.